**Justin Norden on clinical judgment**

Justin Norden, the physician who founded Qualified Health, said the company's system amplifies clinical judgment and does not replace it. "I could spend hours looking through charts and find things to worry about," he said in Anthropic's case study. "But you can't do that on 10,000 patients." In his account, the system lets clinicians apply their expertise at a scope that was previously impossible.